# Specification for a lint rule that flags budget removal

**Purpose.** Our repository calls Claude Managed Agents (beta) from several languages. A session created with a budget has a spending cap, and an update that sets the budget to null removes it. This rule warns wherever that update is written.

**Why it deserves a warning.** Removal runs in one direction. The API accepts a non-null `budget` (named `Budget` in C# and Go) only if the session has a budget when the update arrives. Code that clears the cap and plans to restore it later cannot work, for the same reason that a budget cannot be attached to a session created without one.

**Patterns to match in session update calls.**

- Raw JSON: `"budget": null`
- CLI: `--budget null`
- C#: `Budget = null`
- Go: `Budget: param.NullStruct[anthropic.BetaManagedAgentsBudgetLimitParam]()`
- Java: `.budget(Optional.empty())`
- PHP: `requestOptions: ['extraBodyParams' => ['budget' => null]]`
- Python: `budget=None`
- Ruby: `budget: nil`
- Rust: `.budget(Nullable::Null)`
- TypeScript: `budget: null`

The Go and PHP forms look least like a plain null assignment, so each needs its own matcher.

**Warning text.** "This removes the session budget permanently. To let a session paused at its cap continue under a limit, send a new `max_list_cost` instead."

**Help text shown on request.** A replacement cap keeps the session budgeted. Its amount is expressed in cents ("500" is $5), and it has to be strictly greater than the list cost the session has already consumed.

**Suppression.** An inline comment may silence the rule where an uncapped session is what the author intends.